**Q: What do I need to gather before applying for a constrained product under the Cyber Verification Program?**

A constrained product in Anthropic's Cyber Verification Program (CVP) is one that customers use for defensive security work without directing the model or seeing its raw output. For the application, have these ready:

- a description of what the product does, who uses it, and how customers interact with it
- links to the product
- a security contact
- the name and title of the company officer who signs off

Supporting materials are optional. Applications are accepted for Defense Access, data retention must be on, and your organization needs an approved CVP tier before it can apply in the Verification Portal. Each product requires a separate approval.